Claim payload handling and SDK version differences are the two things to compare when a Zoom Video SDK join works on the other platforms but fails authentication on a single one. Claims are the values carried in the token, such as role or permissions. The Zoom plugin's Video SDK Token Contract Test Spec, in Anthropic's knowledge-work-plugins repository, gives this advice under the symptom `join failed/auth` occurring on one platform only.